Agent tool calls can appear in a chat as interactive generative UI components, while replies stream token by token through event deltas. A personal finance assistant app shows both, along with how to bridge a managed-agent session to the AG-UI protocol; a Claude Managed Agent sits behind it and CopilotKit renders it. In Claude Quickstarts, the anthropics/claude-quickstarts repository on GitHub, the app is titled Managed Agents with CopilotKit and AG-UI.